Suppose a public Slack channel stores its own Claude Tag model, instructions and environment, and someone starts a new channel from it in the same workspace. The new channel can inherit the original's instructions and environment, but not its model, because the original contributes nothing else. It sits just above the new channel and below the workspace, and only for as long as it stays public and in that workspace. The beta Claude Tag API, limited to Claude Enterprise organizations, calls the new channel a code channel and the original its parent.